**The first thing to check before automating Claude's Slack channels**

Giving every new project channel its own Claude instructions without manual work starts with one eligibility question: is the organization a Claude Enterprise organization? If it isn't, the programmatic route is closed. If it is, its systems can change and audit the settings of Slack workspaces and channels through the Claude Tag API, which is a beta and is offered to Claude Enterprise organizations alone.